**Design note: automating workspace rate limits on Claude Platform**

*Goal.* A platform team runs Development and Production workspaces inside one Claude Platform organization. A workspace is a unit that separates Claude API usage within the organization. The team wants a scheduled job to keep Development's rate limits low so that experiments leave capacity for live traffic.

*Interface.* The job uses the Rate Limits API. That API reads the current rate limits of the organization and of its workspaces, and it sets workspace rate limits. A workspace rate limit restricts requests per minute, input tokens per minute or output tokens per minute.

*Decision 1: read the organization's limit before writing.* The API stores a workspace value that exceeds the organization's, yet it enforces the lower number. A stored value therefore doesn't prove what is in effect. The job compares the two and reports the smaller as the effective limit.

*Decision 2: always give Development an explicit limit.* A workspace without its own limits matches the organization's, so leaving Development unset would place no lower ceiling on it. Production can remain unset if it should have the full organization limits.

*Decision 3: don't treat the sum of workspace limits as capacity.* Organization-wide limits apply at all times, including when the workspace limits add up to a larger figure. The planning report uses the organization's limit as the total.

*Out of scope.* Raising capacity is not something this job can do, because workspace limits can keep a workspace under the organization's limits and cannot increase them.